The booking system at a chain of escape rooms issues two keys: one that can view reservations, and one that can also refund and cancel them. A developer is choosing which to provide so that Claude can answer "is the 7 p.m. slot free?" in Slack.

The view-only key is the one to store. A Claude Tag Bundle can hold credentials for outside services, and anyone who can work with Claude where that Bundle is attached can have Claude use the credential. If game hosts share the channel with managers, each of them could ask Claude to do what the key permits. The secret should therefore carry only the access that Claude needs. The developer adds it with the Claude Tag API, which is in beta and available only to Claude Enterprise organizations.